Outbound-only connectivity, end-to-end encryption and IP validation are the strong defaults built into the architecture of MCP tunnels on Claude Platform, a research preview feature. These protections are a starting point and do not settle the matter alone. How secure the tunnel stack ends up being also depends on the choices the operator makes when configuring it and on how it is run afterward.